The security team at a retail chain has finished its review, and Rafael Mendoza, the Enterprise Owner for Claude, is tempted to switch every employee over to the combined chat and Cowork experience at once. He has not yet agreed with anyone how it should be configured or how much the company will spend.

Rafael is moving his organization to unified Claude, which brings chat and Cowork together, and he has reached the third of four stages. The Claude Academy collection "Move your organization to unified Claude" calls it "Set up and pilot." The stage says to agree the organization's settings and spend, and then to start small. It sits after "Review security" and before "Roll out to everyone." So Rafael settles settings and spend with his colleagues first, begins with a small pilot, and leaves the company-wide launch for stage four.